**Q: What statuses can a rate have in Claude for Manufacturing, and which ones let a quote be priced?**

Every commercial rate is in exactly one of four states, recorded in the profile's `### Commercial rates` section:

```markdown
- **Labor rate:** set in environment (MFG_LABOR_RATE)
- **Labor rate:** confirmed 71.00/hr - given by Pat Doyle, 2026-10-02
- **Labor rate:** placeholder 62.00/hr - assumed from the FY25 budget, not confirmed
- **Labor rate:** not set - see gaps
```

These example lines show the states "set in environment", "confirmed in profile", "placeholder" and "not set". The first records the variable's name only, never its value. A confirmed rate records who gave it and the date. The first three states price the job, with a placeholder labelled "placeholder rate — not confirmed". A rate that is not set blocks the line it feeds.